**Claude's Microsoft 365 connector, work account: does the MCP server hold my credentials?**

It doesn't. For work or school accounts, the MCP (Model Context Protocol) server behind Claude's Microsoft 365 connector neither stores nor manages credentials. They are encrypted and managed by Anthropic's backend infrastructure.

Access to the Microsoft Graph API, which the connector uses to reach your Microsoft 365 data, relies on an On-Behalf-Of token exchange. Microsoft's Azure SDK handles that exchange and the related caching on a per-user basis. So the responsibilities are split: Anthropic's backend manages the encrypted credentials, the Azure SDK handles token exchange and caching per user, and the MCP server stays out of credential storage.